**How to find the guides for a custom Zoom video app**

These steps use the use-case index of `zoom-general`, a skill in the partner-built Zoom plugin in anthropics/knowledge-work-plugins.

1. **Settle the SDK.** "Custom Video" weighs the Video SDK against related components for custom session UX. If the goal is a custom UI around a real Zoom meeting, switch to "Custom Meeting UI (Web)", which relies on Meeting SDK Component View.
2. **Consider prebuilt UI.** "Prebuilt Video UI" delivers a Video SDK-based interface faster through the UI Toolkit.
3. **Match your platforms.** Flutter mobile apps and React Native each have a video sessions guide. For native work, the Video SDK multi-platform guide covers Unity and the Meeting SDK one covers Unreal. Both also cover Android, iOS, and macOS, with shared auth and version controls.
4. **Plan recordings.** "Video SDK Bring Your Own Storage" sends cloud recordings directly to your own S3 bucket. "Raw Recording" captures raw streams for custom recording and processing pipelines. "Recording Download Pipeline" automates retrieval and storage, and "Recording & Transcription" manages post-meeting recordings and transcript workflows.
5. **Tune the client.** "HD Video Resolution" enables and troubleshoots high-definition requirements, "SDK Size Optimization" cuts bundle/runtime footprint, and "SDK Wrappers and GUI" evaluates wrapper patterns and GUI frameworks.
6. **Test and release.** Use "Testing and Development" for mocks, local testing patterns, and safe development loops, then "Marketplace Publishing" to ship through Marketplace review. "Enterprise App Deployment" handles deployment, governance, and operation at enterprise scale.
7. **Measure.** "QSS Monitoring" watches quality statistics and performance indicators, while "Minutes Calculation" and "Usage Reporting and Analytics" handle usage metrics and reporting data.